**Finding out who belongs to an organization**

To see the members of an organization through the Claude API, call `GET /v1/organizations/users`. That endpoint is named List Users. If the user ID of a particular member is already known, the member can be retrieved directly by appending the ID to the path, as in `GET /v1/organizations/users/{user_id}`. The Claude API calls this second Organization endpoint Get User.